**Getting the bytes of a project attachment**

Suppose a call to a project's attachments endpoint in the Claude Compliance API has returned an item of type `project_file`, and its binary content is wanted next. The step is to take that item's id and send it to the chat file download route. Concretely, the id replaces `{claude_file_id}` in `GET /v1/compliance/apps/chats/files/{claude_file_id}/content`. That route, named "Download file content", therefore serves both files referenced in chat messages and `project_file` attachments.